**Group Policy blocking PowerShell 5.1 on older Claude Code versions**

Having PowerShell 7 installed didn't help Windows machines running Claude Code before v2.1.212 if Group Policy blocked Windows PowerShell 5.1, because 5.1 was the only PowerShell used to launch the background service. Background sessions on those machines failed with `Couldn't start the session — EUNKNOWN: unknown error, uv_spawn`. Moving to v2.1.212 or later resolves it. Without upgrading, the workaround is to host the service in the foreground of a separate terminal before starting the session, accepting that it ends when that terminal closes. The command for this is `claude daemon run`.